**Which rule controls a command in Claude Code**

Allowing or denying a command in Claude Code starts with knowing which tool runs it. Commands issued through the Monitor tool fall under the same rule format as commands issued through the Bash tool, so one command-pattern rule such as `Bash(npm run *)` handles both. The PowerShell tool has a format of its own, and a pattern for it is written like `PowerShell(Get-ChildItem *)`. In each case the text in parentheses is a command pattern.